"Need to teach photosynthesis tomorrow" never uses the words "lesson plan", yet it shows that a teacher needs new instructional content created. That need is the core signal, and such implied requests are treated as triggers alongside direct asks for a lesson plan, mini-lesson, unit plan or daily plan. Both kinds of request trigger `k12-lesson-plan-creation`, one of Anthropic's agent skills for K-12 teachers.